Claude Science, Anthropic's beta application for every digital step of life science, is one part of a broader Claude product family. According to Anthropic's Claude Science product guide, that family includes Claude Chat, Claude Cowork, Claude Code, Claude for Microsoft 365, the Claude Platform, and Claude Managed Agents. The guide covers which of these surfaces to reach for when.